The folders on a museum audio-guide developer's laptop are called "Thing1", "NewGuide" and "Test_Final". Each holds instructions that teach Claude one job, and she wants labels that say what the job is.

On Claude Platform these folders are Agent Skills. Each has a `SKILL.md` file whose YAML frontmatter includes a `name` field. Anthropic suggests the gerund form for that name, meaning a verb plus -ing, because it clearly describes the activity or capability that the Skill provides. Typical examples are `processing-pdfs`, `analyzing-spreadsheets`, `managing-databases`, `testing-code` and `writing-documentation`.

Only lowercase letters, numbers and hyphens are allowed in `name`, so capitals and underscores have to go. Her script-writing folder becomes:

```yaml
---
name: writing-tour-scripts
description: Writes audio tour scripts from exhibit notes. Use when the user asks for narration or a tour script.
---
```